eSentire is a managed detection and response provider that protects critical infrastructure in 80+ countries. It uses Claude to replicate the investigative processes of its elite SOC (security operations center) analysts. Anthropic's article "Building AI agents for startups," published November 3, 2025, reported that eSentire achieved 95% accuracy, compressed analysis from 5 hours to 7 minutes and had a 99.3% threat suppression rate.